Adaptive thinking, which Claude Opus 4.8 uses when a request sets `thinking: {type: "adaptive"}`, may trigger more often than wanted if the system prompt is large or complex. Added guidance can steer it, for example:

```text
Thinking adds latency and should only be used when it will meaningfully improve answer quality — typically for problems that require multistep reasoning. When in doubt, respond directly.
```

Measure the effect that this or any other prompting change has on performance.